The example report for the review-reputation skill, in Anthropic's small-business plugin, follows a set order. It opens with a headline rating for a 90-day window compared with the prior 90 days. Next come "Sources pulled," then "Themes," then "Reviews needing a response," then "Quiet customers." The last part is titled "Do these three things this week." In the sample for Okonkwo Mechanical, the headline is a Google rating of 4.3 from 34 reviews, down from 4.6.